Leila, a wedding photographer, is happy to have an assistant message couples and set up appointments, but she dreads the wrong wording going out or a consultation landing at the wrong hour. She keeps her enquiries in Supersei, a sales CRM, and uses the Supersei CRM connector with Claude. The connector's marketplace listing describes two checks. Single sends and bookings show the exact text or slot first, so Leila sees the words of a WhatsApp message or email, or the time of a meeting, before it goes ahead. Bulk actions, which affect many records at once, are prepared as drafts and need a confirmed count. The listing places both checks under the statement "Safety is built in."